`plugin.json`, the manifest that a Claude plugin keeps in its `.claude-plugin/` folder, has six fields that every Claude surface and Anthropic's directory read: `name`, `displayName`, `version`, `description`, `author`, and `license`. The `author` value is an object with its own `name` and `url`. This manifest for a fictional `expense-reports` plugin sets all six:

```json
{
  "name": "expense-reports",
  "displayName": "Expense Reports",
  "version": "1.0.0",
  "description": "File, track, and approve expense reports from a conversation, using your finance system's connector and your company's approval rules.",
  "author": { "name": "Example Corp", "url": "https://example.com" },
  "license": "MIT"
}
```